**Q: Claude Enterprise activation credits, June 2026: did they expire, and what happened when someone burned through the $1,000?**

They had a fixed lifespan. The Claude Enterprise per-seat activation credits that Anthropic announced on June 2, 2026, worth $1,000 for each eligible new Claude Code or Claude Cowork user on a usage-based Claude Enterprise plan, were set to expire 90 days after they were issued. That window counted from the date of issue, which came when the user sent their first Claude Code or Cowork message. Once a user had spent the full amount, their usage was billed as normal.